**Questions and answers on reading usage report rows**

These questions concern the legacy Claude Enterprise endpoint `GET /v1/organizations/analytics/usage_report`, which returns token usage in time buckets and needs an API key with the `read:analytics` scope. For new integrations, use `GET /v1/organizations/analytics/usage`.

*Is `requests` always a count of HTTP requests?*
No. It is the number of API requests in the row's scope, with one exception: sandbox and code-execution events are counted as execution spans. Those rows show `product: null`. The field itself can also be null.

*What format does `model` use?*
With `model` in `group_by[]`, the field holds a model name such as `claude-opus-5-5`, written the way the `models[]` filter accepts it.

*Does the `science` row show all Claude Science activity?*
Not necessarily. In the `product` field, `science` is Claude Science, yet use of the Claude Science plugin in chat and Cowork can be reported under `chat`, `cowork` or `chat_cowork_unified`.

*How do `engaged` and `proactive` differ?*
Both are values of `claude_tag_category`, the spend category for Claude Tag (Claude in Slack), which is populated when it is listed in `group_by[]`. `engaged` means that a person addressed Claude in a channel or thread. `proactive` means that Claude responded without being addressed.

*What are the other Claude Tag categories?*
`dm` is direct messages with Claude, `scheduled` is a scheduled routine that ran, and `monitoring` is Claude watching a channel that it was asked to monitor.

*Can code treat those five categories as a closed list?*
It should not, because new categories may be added over time. It should also expect null, which is what `claude_tag_category` holds for usage that is not Claude Tag.